EFS on Amazon Bedrock and on Claude Models on Google Cloud (Google managed) is not currently available to a company that has a Business Associate Agreement (BAA) with Anthropic. EFS stands for Enterprise Frontier Safeguards, which is in beta. Since HIPAA readiness needs a BAA, a customer already using EFS on either of those platforms should ask its Anthropic account team before it turns on HIPAA readiness.